`name` and `description` are the YAML frontmatter fields in `SKILL.md`, the top-level file of an Agent Skill used with the Claude API. The `name` may have up to 64 characters, drawn only from lowercase letters, numbers and hyphens. It can't contain XML tags or the reserved words `anthropic` and `claude`. The `description` must be non-empty, is limited to 1,024 characters, and can't include XML tags either.